**Q: Claude Desktop is warning that Claude may stop connecting to one of my SSH hosts, and a coworker got "Incompatible SSH server". Are these related?**

They are. Both mean that the SSH server or your key needs a different encryption method. The messages in this group are:

- A warning that Claude may stop connecting to a host
- `Incompatible SSH server`, or `Ask <host>’s admin to update its SSH server`
- `DSA keys not supported`, or `Add a newer SSH key on <host>`

To learn which method has to change, select **Details** in the warning or **View details** in the error. Make the change that matches what you read there, and then quit and reopen Claude Desktop.